A company serving customers in many languages may want to avoid building one chatbot per language or running an extensive translation process for every language it supports. Neither is required when the support chatbot is built on Claude, which can converse in more than 200 languages. This ability is why a need for scalable multilingual support points toward Claude for support chat.